**Q: I honestly can't tell how chatty my background agent should be. Some days it pings me constantly, and I worry that turning it down will hide something important. Any guidance?**

Anthropic's guide "Building always-on agents" describes that same trade-off. An agent that sends too many messages becomes noisy, while one that doesn't send enough misses things the user needs to know. Anthropic recommends building evals to find the right balance for your agent. The guide also suggests a starting point: in practice, it's better for the agent "to start quiet and then earn more of the user's attention over time."